# Removing users from Claude Enterprise: access versus data

When an organization finishes moving from Claude Enterprise to Claude Desktop on 3P, the desktop app configured to use a third-party inference provider, it removes users from the old organization. Removal affects access and data in different ways, and its mechanics depend on how accounts are provisioned.

**Provisioning decides how removal happens.** Under SCIM, which syncs a directory from the identity provider (IdP), taking a user out of the IdP app removes that user from Claude automatically. Under JIT (just-in-time) provisioning, the user stays in the member list until an admin removes them. A user who is removed only in Claude is added again at their next SSO login.

**A shared directory needs a check first.** An Enterprise Admin Console organization, which can deliver settings to Claude Desktop on 3P devices, may share its SCIM directory with the Claude Enterprise organization. In that case, admins should find out how removing users from the IdP app affects the console organization before they remove anyone.

**Access ends at once, but data remains.** A removed user loses access immediately. The account and its data are not deleted by the removal, and deleting a removed user's data is a request to Anthropic Support.

**Exports still cover removed users.** The wind-down includes a final organization export, which only the Primary Owner can run, and a final audit log export. Data belonging to a removed user is still included in the Primary Owner's exports.